**Q: Can Monitor listen to a WebSocket? What does the input look like?**

It can, on Claude Code v2.1.195 or later. The `Monitor` tool, which streams background events to Claude in the Claude Agent SDK for Python, has a `ws` input for this. Its value is a dict shaped as `{"url": str, "protocols": list[str] | None}`, so `url` is a string and `protocols` is either a list of strings or None. Monitor opens the WebSocket and emits one event for each text frame.

```python
{
    "ws": {"url": "wss://example.com/events", "protocols": None},
    "description": "Watch the deploy event stream",
}
```

The alternative source is `command`, a shell script. A call provides exactly one of them, so an input with `ws` has no `command`.